**`/advisor` and the prompt cache in Claude Code**

The `/advisor` command turns Claude Code's deprecated advisor tool (a second model that Claude consults) on or off, and doing so mid-session does not invalidate the main model's prompt cache. Unlike switching models, the toggle keeps the cached prefix intact. Guidance the advisor returns is cached as part of the transcript on later turns. The advisor model's own read of the conversation is different: it is not cached, so every advisor call processes the full transcript anew, with no reuse between calls.